Sam owns a small moving company and has just had his dispatch software hooked up so it can feed his recurring report. He is cautious and wants to know whether a newly added tool plays by looser rules than the ones that were supported from the start.

It gets the same treatment. In the report-pack skill of Anthropic's Small Business plugin, a tool connected through the `build-connector` skill joins report-pack like any other optional connector and is subject to the same approval gates. An approval gate is a point where Claude pauses for the owner's confirmation. In report-pack, a brand-new pack gets one confirmation of its spec before it runs, while a saved pack reruns without one. The plugin's general commitment is that nothing sends, posts or gets paid without the owner's say-so. Adding Sam's dispatch tool leaves those gates as they are.